Payday cannot slip. That is the rule for an application owner at a payroll provider whose calculation engine sits on an outdated framework. He needs it on a current one, yet the overtime and deduction rules buried inside must survive the move.

Anthropic describes this use of Claude Code as "systematic transformation" on its code modernization page. The company says teams transform legacy codebases systematically while maintaining business continuity, which means the business keeps operating through the change. It states that Claude Code preserves critical business logic while modernizing to current frameworks. Business logic here is the rules the software applies on the company's behalf, like the owner's overtime and deduction calculations. In Anthropic's account, the framework underneath is updated while the critical rules are carried over, which is the split the application owner requires.